**Token usage in a Programmatic Tool Calling response**

Programmatic Tool Calling (PTC) can cut token consumption on the Claude API because tool results are handled by Claude's code in the code execution environment before anything reaches the context window. The Claude Cookbook example published November 24, 2025 gave a concrete measurement with `claude-sonnet-4-6`. After 8 programmatic calls to `get_expenses`, a mock tool that can return several hundred records per employee, the next response used 4,751 input tokens and 679 output tokens, 5,430 in total.